**After my MCP server sends a 401, how does Claude know where my login page is? Do I have to configure that with Anthropic somewhere?**

No, nothing about your server is hard-coded in Claude. It discovers the sign-in location in two fetches.

First, Claude reads the `resource_metadata` URL in your `WWW-Authenticate` header and fetches it. That URL serves your protected resource metadata, a small JSON document defined by RFC 9728, which names your MCP endpoint as the `resource` and lists the authorization server that issues tokens for it.

Second, Claude fetches that authorization server's RFC 8414 metadata, where it finds the `/authorize` and `/token` endpoints. For a connector that uses lazy authentication, with sign-in deferred until a protected tool call, both documents need to be served.